# Three Ways a policy-starter Draft Marks Unsettled Content

Drafts produced under the `policy-starter` skill of Anthropic's ai-governance-legal plugin hand decisions back to an attorney through three different markers. Each one signals a different kind of gap in the draft AI usage policy.

| Marker | Where it appears | What it means |
|---|---|---|
| `[review]` | Inline, inside a rule | A "fill in the specifics" item |
| Open questions | Bottom of each policy section, 2-3 of them | A "we don't have a position here yet" item |
| `[review — adapted, no direct source]` | On a substantive rule | The rule cannot be traced to a cited document |

**Inline flags** cover every specific threshold, number, named tool, named vendor and escalation contact in the substantive rules. The skill illustrates this with a rule such as:

```
Confidential client data may not be entered into [general-purpose consumer AI tools] `[review — list tools, or reference the approved-tools list]`.
```

The same flag is used for hard calls. Whether paralegals should be permitted to use AI for first-draft work is a `[review]` item, and Claude is told not to turn it into a recommended position. A specific vendor, tool or consequence is treated likewise: Claude flags it and supplies context on what a typical decision would be, without saying what this user's decision should be.

**Open questions** are decisions the attorney needs to make before that part of the policy is ready.

**The adapted-rule flag** enforces the skill's ban on invented policy language. A substantive rule is either traceable to a cited model policy, guidance document or regulation, or it carries that flag.